Two teachers at the same school face opposite starting points. Marcus has only a subject, the water cycle, and nothing written down. Elena has a twelve-page curriculum report and a page of scribbled meeting notes that must become slides for a staff meeting.

Brightdeck, a plugin in the Claude marketplace that builds PowerPoint presentations inside Claude, accepts both kinds of input. It can generate a full presentation from a topic, an outline or a prompt, which covers Marcus: he gives it the subject, or a short outline if he writes one, and gets a complete deck. It can also turn documents, reports and rough notes into a slide deck, which covers Elena: her report and her unpolished notes are each material that Brightdeck can convert into slides.